**Using a paid Claude plan after cancelling it**

Someone who cancels partway through a billing period keeps paid access to Claude for the rest of that period. If a Max subscriber cancels with two weeks remaining before the period closes, for example, Max stays usable for those two weeks. The reason is the timing rule for Pro, Max, and Ultra subscriptions: a cancellation becomes effective only once the current billing period ends.